`.cacheControl(CacheControlEphemeral)` sets prompt cache control in the Claude Java SDK, and it appears on more than one builder. `TextBlockParam.builder()` has it for an individual text block. `MessageCreateParams.Builder` has a top-level version on the request, and `Tool.builder()` has one for a tool definition. All three accept a `CacheControlEphemeral` object.

```java
MessageCreateParams params = MessageCreateParams.builder()
    .model("claude-opus-5-6")
    .maxTokens(16000L)
    .cacheControl(CacheControlEphemeral.builder().build())  // top-level
    .addUserMessage("Hello")
    .build();
```